Every Monday, Tomás, who manages renovations for a small building firm, opens a new chat and retypes the same background: which client chose oak flooring, which supplier was dropped, and how he likes estimates laid out. He wants to stop repeating himself.

The Vertiso Memory plugin in the Claude marketplace is aimed at this problem. According to its listing, a user connects it once, and the assistant can then capture and recall durable facts, decisions, preferences and project context across every tool the user uses, rather than starting from scratch in each new conversation. Those four categories cover what Tomás keeps retyping. The flooring choice is a fact, dropping the supplier is a decision, the estimate layout is a preference, and the state of each job is project context.